`IMeetingAudioController` is the Zoom Windows Meeting SDK's example of a Level 2 feature, meaning a controller obtained directly from the meeting service after joining a meeting. The Zoom plugin's singleton hierarchy guide shows basic audio in three lines: get the controller, call `JoinVoip()`, then call `MuteAudio` with a user ID and `true`. A user ID of 0 refers to the app's own user.

```cpp
// Get controller
IMeetingAudioController* audioCtrl = meetingService->GetMeetingAudioController();

// Use it
audioCtrl->JoinVoip();
audioCtrl->MuteAudio(0, true);  // 0 = self
```